**RAG mode for Claude projects**

RAG mode, short for retrieval augmented generation, expands the capacity of a Claude project. On paid Claude plans it switches on automatically when the project's knowledge approaches the context window limit, so the user doesn't have to enable it at that point. Project knowledge means the documents, text files and code snippets uploaded to the project's knowledge base for use across its chats.